Security and compliance requirements are the last item on the week-one request list in Anthropic's article "Don't let infrastructure slow down your agent build." The article recommends obtaining a written list of the information security, privacy and audit requirements for the agent and for each component before design starts, and asking those teams before production-grade building begins. Security, compliance and audit teams usually own the requirements. The process can be slowed when they are spread across several teams.